**Allowing a provider-prefixed model through Claude Code's allowlist**

Suppose Opus is pinned on Amazon Bedrock as `us.anthropic.claude-opus-4-8` and an administrator wants to permit that specific model. The `us.anthropic.` prefix is not stripped during allowlist matching, so the administrator lists the whole string, copied from `ANTHROPIC_DEFAULT_OPUS_MODEL`, or maps the model with a `modelOverrides` entry. A `[1m]` suffix makes no difference, since it is dropped from both sides of the comparison. The list in question is `availableModels`, which also accepts aliases like `opus` and version prefixes like `claude-opus-4-8`.